At an independent bookstore chain, a marketing assistant reuses a skill that a colleague built for writing shelf-talker blurbs. Signed in as himself, he sets an agent to produce new blurbs every Thursday. Creation goes through without complaint. Thursday comes and no blurbs appear, and the same happens a week later.

The self-hosted Claude Managed Agents server is behaving as designed. A scheduled deployment created with a person's sign-in runs as that person, with the default access of the `user` role. When the runs need a subagent, skill, or memory store that belongs to someone else, the server still saves the scheduled deployment, then refuses every run.

A successful save is therefore no proof that runs will start. Before creating one, check who owns each subagent, skill, and memory store involved. Afterward, the server API key can list the runs that have errors.